**The `sensitivityLabels` field**

`sensitivityLabels` lists the Microsoft Purview labels that the local Microsoft 365 connector in Claude Desktop blocks. It goes inside the Microsoft 365 entry in `managedMcpServers` when you write the JSON, plist, or registry value yourself. Each item has a `labelId` (the label's GUID) and an `effect` of `block`:

```json
{
  "name": "Microsoft 365",
  "server": "microsoft365",
  "tenantId": "DIRECTORY_TENANT_ID",
  "clientId": "APPLICATION_CLIENT_ID",
  "sensitivityLabels": [
    { "labelId": "LABEL_GUID_1", "effect": "block" }
  ]
}
```

The in-app configuration window and the Enterprise Admin Console offer the same setting under **Connectors**, in the server's **Sensitivity labels** area.